`BetaManagedAgentsBedrockAgentListItemModel` describes an agent's model as it appears in an agent list in the beta Claude Managed Agents API for Amazon Bedrock. The object contains the model ID and nothing else. Any other settings of the model are absent from the list, and they are read by retrieving the agent itself with `GET /anthropic/v1/agents/{agent_id}`.